The model × effort walk in a cost-reduction search for a Claude-powered app tests cells, each a model tier paired with an effort level, and finds which pass the eval. Its verdict on cheaper cells expires once the prompt changes, because cleanup can make a failing cell viable. In one measured migration, the mid tier's low-effort cell scored 0.64 under the dated prompt and 0.98 after a transcript-driven cleanup done on the frozen model.